Getting a model gateway's key to a self-hosted Claude Managed Agents server differs by install. With the Compose stack, you pass the environment variable to the server yourself. With Kubernetes, the server chart does the passing, provided that the key is stored under the name that `env` gives in `inference.credentials`, such as `LLM_GATEWAY_KEY`. Store it ahead of `helm install` or `helm upgrade`, or new server pods won't start. The place for it is the `cma-server-upstream` Secret, whose name is different when `earlierNames: true` appears in your server values file.